**Workflows are recommended for teams of agents, so should I enable them when I migrate an agent that only ever had an advisor?**

No. An agent whose `coordinator`-type `agents` list held nothing but an advisor does its own work and just consults that advisor, so it isn't a team. When you move it to `multiagent_20261001` in Claude Managed Agents (beta), enable the `advisor` member and set both `subagents` and `workflows` to disabled. In Python:

```python
multiagent = {
    "type": "multiagent_20261001",
    "advisor": {"type": "enabled", "model": advisor_model},
    "subagents": {"type": "disabled"},
    "workflows": {"type": "disabled"},
}
```

Send this whole block in one `agents.update()`. Write both disabled members explicitly, since a change of type replaces the block, omitted members take their defaults, and workflows default to on. Advisor models and this type are not available on Amazon Bedrock.